**Claude Opus compared with Claude Sonnet on incomplete tool requests**

Claude Opus models, such as Claude Opus 5.6, are much more likely to spot that a user's prompt omits a value a tool requires, and to ask for it. Claude Sonnet models, such as Claude Sonnet 5.6, are less predictable here in Claude API tool use: they might ask, particularly if prompted to think before producing the tool request, or they might infer a reasonable value. None of this is guaranteed, least of all with more ambiguous prompts or less capable models.